arfiti-bill-processing is the Arfiti plugin's skill for taking one incoming vendor bill through the Arfiti finance system end to end, using the MCP tools only. According to the plugin's Claude marketplace listing, it reads the document, finds or delegates the vendor, and then chooses accounts and tax codes from sources that include vendor defaults and history.